**Keeping private keys out of annotations and command lines**

A secret value can end up in an annotation or on a command line, depending on how the Kubernetes Secret is created. The annotation copy is the default behavior of `kubectl apply`, and the command-line exposure comes from passing the value with `--from-literal`. For these reasons, an operator running Claude Code's self-hosted Agent Proxy in a pod uses neither method for the Agent Proxy key, and avoids both for every other private key as well.